# Briefing: how raw video travels from a participant to a file

The zoom-meeting-sdk-windows skill, one of the skills in the partner-built Zoom plugin, demonstrates capturing a participant's raw video with the Zoom Meeting SDK for Windows. Two objects do the work. The renderer, an `IZoomSDKRenderer*` called `videoHelper`, holds the subscription. The delegate, `videoSource`, is an instance of a class derived from `IZoomSDKRendererDelegate` and receives the results.

**Setup.** Capture takes three steps. Raw recording starts first. Next, `createRenderer(&videoHelper, videoSource)` creates the renderer with its delegate. Finally, `videoHelper->setRawDataResolution(ZoomSDKResolution_720P)` chooses the resolution and `videoHelper->subscribe(userId, RAW_DATA_TYPE_VIDEO)` picks the participant by `uint32_t` user ID. Each of the three steps includes a check for `SDKERR_SUCCESS`, and the function returns `false` when one fails.

**Delivery.** The delegate in the example overrides three methods:

```cpp
void onRawDataFrameReceived(YUVRawDataI420* data) override;
void onRawDataStatusChanged(RawDataStatus status) override;
void onRendererBeDestroyed() override;
```

Frames come in through the first of these.

**Size.** Each frame is I420 (YUV420), stored as three planes. Y occupies width × height bytes at full resolution. U and V each occupy (width/2) × (height/2) bytes, a quarter of Y, which brings the frame to 1.5 times width × height.

**Storage and playback.** The example opens `output.yuv` with `std::ios::binary | std::ios::app`, so every frame is appended, and it writes the planes in Y, U, V order. According to the skill, the file plays back with `ffplay -f rawvideo -pixel_format yuv420p -video_size 1280x720 output.yuv`.